**Running a Bedrock session as the agent's role**

For some callers, the IAM role of a Claude Managed Agents session on Amazon Bedrock (beta) has to come from the agent. Their `POST /anthropic/v1/sessions` request sends nothing but an agent ID in `agent`, and that agent needs its own `execution_identity`, because an agent without a role produces a 400 error. Adding `role_arn` or `execution_identity` to the request makes it fail. These are callers signed in through an identity provider, known as `person_actor`.

```json
"agent": "<agent ID>"
```